Console Admin API keys, tokens with the `org:admin` scope and Enterprise Admin API keys are the admin credentials for Claude organizations. The first two serve a Claude Console organization, managed at `platform.claude.com`, and reach the whole organization. The Enterprise Admin API key serves a Claude Enterprise organization, managed at `claude.ai`, and its reach is whatever its scopes allow.